Suppose a call to `GET /v1/compliance/transparency_log/keys` returns a signing key for the beta Access Transparency log. Appearing in that Compliance API response does not make the key legitimate. Absence from Anthropic's out-of-API list is disqualifying, and retirement never explains an absence, since keys taken out of service keep their entries and service dates. The list to consult is the "Published key fingerprints" table in Anthropic's documentation.